Visitors at a planetarium kiosk type a question about Saturn and wander off before anything appears. The developer likes the answers that the Claude API returns and has been given no priorities beyond keeping people at the screen.

With no other order set, the levers to test first are the request and display settings: caching, streaming and thinking display. Their target is the wait itself, or the portion of it that a visitor actually sees, and they aim to leave the model's abilities unchanged. Changes to what the model reads or writes come second, and tradeoffs such as lower effort or another model come last.

Aiming to preserve ability does not excuse these settings from testing. The developer runs the eval, a fixed set of visitor questions with checked answers, on each setting before it reaches the kiosk floor.